**Q: Is there a worked example from Anthropic for handling declined Claude API requests myself? What does it actually walk through?**

There is, and it's titled "Retrying a refused request on another model." A refusal is a request that the model declined, and the Claude Platform example handles one in three steps:

1. **Detect.** Your own application code recognizes that the request was refused.
2. **Resend.** Your code sends that request to a second model.
3. **Stay.** The conversation remains on the second model afterward.

All three belong to the pattern, so an implementation that stops after the resend covers only two thirds of it. To choose the second model, pair the example with Anthropic's "Fallback models" reference, which lists the models that can take over a refused request.